**Decoding an upload on an Inference hooks server (Python)**

Scanning an uploaded file requires its bytes, and a file frame from Inference hooks doesn't always carry them. They are absent if the organization hasn't turned content on (`not_enabled`), if the upload route doesn't send content (`not_supported`), or for a cause matching neither (`null`). Otherwise the entire file, as the route received it, comes in padded RFC 4648 section 4 base64. The switch is `file.content.type`: `base64` brings `data`, and `not_sent` brings `reason`. File checks are beta and require Claude Enterprise. Here `frame` is the parsed request body:

```python
import base64

content = frame["file"]["content"]
if content["type"] == "base64":
    raw = base64.b64decode(content["data"])
else:
    reason = content["reason"]
```